The founder of a small site-monitoring service is reconciling his Claude API usage. His agent asks the server to run shell checks, and he has budgeted 325 extra input tokens per request on `claude-opus-5-6` for that ability. The observed overhead is higher, and he suspects a bug in his spreadsheet.

The spreadsheet is missing a second charge. The 325 tokens cover only the definition of the Claude bash tool, the tool through which Claude requests shell commands. That figure holds for Claude 4.7 and later models and Claude Mythos Preview, while Claude 4.6 and earlier models add 244. Claude Platform also applies a tool use system prompt whenever a request contains any tool at all, and that prompt is set per model. The bash definition is added to it and does not replace it. His estimate needs both lines: the model's tool use system prompt, plus the bash definition.